**An attestation object on a `not_attested` control**

*Odd one: a Compliance API Security posture control has status `not_attested`, yet its `attestation` field is filled in. I thought that field only appeared for active attestations.*

The field isn't limited to active ones. `attestation` holds the attestation that the response shows, even while it is not in effect, so a control can look like this (abridged):

```json
{
  "id": "oauth_conditional_access",
  "status": "not_attested",
  "attestation": { "state": "review_due" }
}
```

The `state` field inside it says whether the attestation is in effect. The reverse inference fails too. `attestation` is `null` while `status` is `descriptive`, `not_applicable`, or `not_evaluated`, and in certain other cases, so a `null` does not prove that nobody attested to the control.